**Why a dull integration can beat a clever one**

If the person relying on an integration has no ability to debug it, a later breakage counts heavily against it. On that reasoning, a plain setup that never fails ranks above an ingenious one that stops working down the line. Anthropic's Small Business plugin makes this argument about small business owners in its build-connector skill, which files the mistake as a gotcha titled "choosing clever over boring."